How should a chess training site structure the code that asks Claude to annotate 9,000 archived games? The developer's first draft expects the annotations to come back from the same call that submits the games.

With the Message Batches API, submitting and collecting are separate moments, and the flow has three steps:

1. The system takes the Messages requests the developer sends and creates a new Message Batch from them.
2. It processes that batch asynchronously. Every request is handled independently, so one game's annotation does not depend on another's.
3. The developer polls, meaning checks the batch's status repeatedly, and retrieves the results once processing has ended for all requests.

The chess site therefore needs a submit routine, a status check that runs from time to time, and a download routine that starts only after processing has ended.